**Common area setting scopes in Zoom Phone**

The Zoom Phone common area setting scopes are four granular OAuth scopes, one per action, as listed in the granular scopes reference of the partner-built Zoom plugin in anthropics/knowledge-work-plugins. Every one of them takes an `:admin` or `:master` suffix. The read scope uses a plural `list_` name, while the other three use the singular `common_area_setting`.

```
phone:read:list_common_area_settings    # Get common area settings
phone:write:common_area_setting         # Add common area setting
phone:update:common_area_setting        # Update common area setting
phone:delete:common_area_setting        # Delete common area setting
```